Accountability, transparency, and responsibility in work done with AI all fall under a single competency of the AI Fluency Framework. That competency, whose purpose is to keep collaboration with AI responsible, is called Diligence. Learners meet it in Claude Academy's course "AI Fluency: Framework and Foundations", where it is the last listed of the four core competencies called the 4Ds.